The planning file and the production file spell one part differently. A master scheduler approved the match yesterday and wants to know why a similar one is flagged again today.

The `morning-plant-pulse` skill in Claude for Manufacturing runs with nobody to ask, but it does not decide for people either. When plan and output spell a part differently, it neither drops the row nor joins it silently. It shows the variance labelled provisional, prints both spellings verbatim, and lists each normalization (the rule that treats the spellings as one part) as **proposed, awaiting approval**, for the reader to accept or reject.

Normalizations on the profile's `### Approved normalizations` list are used as they stand. Each overnight run rebuilds the dataset, so that list is what carries a yes from one night to the next.